A front-end engineer is styling source badges for the help chat of a monitoring product, Acme Dashboard, and wants realistic numbers in her placeholder data before the backend exists.

The numbers follow from how the Claude Messages API cites `search_result` blocks, the citable content that an application supplies. Take a `claude-opus-5-6` conversation with citations enabled. Its first user message holds a result whose `source` is "https://docs.company.com/overview", and a later `tool_result` holds one whose `source` is "https://docs.company.com/pricing". Each has a single text block. The two citations carry these values:

| `source` | `search_result_index` | `start_block_index` | `end_block_index` |
| --- | --- | --- | --- |
| https://docs.company.com/overview | 0 | 0 | 1 |
| https://docs.company.com/pricing | 1 | 0 | 1 |

The overview gets 0 because it appears first in the request. The block indices match in both rows because they are positions inside each result's own `content` array, and the end index is exclusive.